**Q: Where do I even begin when making a JSON schema for a Python function that Claude will use as a tool on Amazon Bedrock? A concrete example would help.**

A: Begin by writing a dictionary of all the function's keyword arguments, each with sample data. Suppose this is your function:

```python
def process_data(ids, profile, primary_id, value):
    pass
```

The sample dictionary has one key per argument:

```python
{
    "ids": [1],
    "profile": {"active": True},
    "primary_id": "abc",
    "value": 20
}
```

Here `ids` is a list containing 1, `profile` has `active` set to `True`, `primary_id` is "abc" and `value` is 20. This dictionary is the raw material for the later steps: you convert it to JSON, run it through an online converter to generate the schema, and then add descriptions.